**Azure Entra ID directory extension channel for Office agents**

The Azure Entra ID directory extension channel provides per-user configuration of a custom OpenTelemetry collector in direct provider deployments of Office agents on Microsoft Office (Amazon Bedrock, Google Vertex AI, or a gateway). The keys are registered as directory extension attributes and set with a Microsoft Graph PATCH against the user object. The add-in reads them from the user's ID token through Nested App Authentication (NAA), as `extn.otlp_endpoint` and `extn.otlp_headers`. Azure encodes these values as single-element arrays, which the add-in unwraps automatically. The manifest URL parameters must include `entra_sso=1`.